Four analyses go beyond the positioning, attribution and screening features available to investors who connect Claude to Omega Point. A user can run historical stress tests, use a factor hedge finder, request earned-vs-bought analysis or carry out risk-model evaluation. The listing for the Omega Point connector on the Claude marketplace collects these four under the label "Deeper analysis."